# Questions about Apps, Tasks, Skills, Events and the sidebar in the MCP Inspector web client

The MCP (Model Context Protocol) Inspector web client distinguishes two protocol eras, legacy and modern, and some tabs depend on the era of the connection.

**How do I see a tool's user interface?** Open **Apps**. The tab is offered when the server exposes MCP App tools, and it draws the tool's UI inside a sandboxed frame.

**Where do I follow a long-running tool call?** Use **Tasks**. A legacy-era server enables it through `capabilities.tasks`, and a modern-era server through the tasks extension.

**Does Skills require the modern era?** No. Declaring the Skills extension (SEP-2640) is enough in either era, and the tab then lets you browse and fetch the server's skills.

**My server declares the Events extension. Why is there no Events tab?** The connection must also be modern-era. With both conditions met, you can subscribe to event types and watch occurrences arrive.

**Can I keep Tasks visible while using Tools or Resources?** Yes. Tasks, Logs, Protocol, Network and Console make up the *monitor group*. Pinning the group moves them from the tab bar to a column on the right. Dragging its edge sets a width between 480 and 720 pixels, with a lower ceiling on narrower windows so that at least 768 pixels remain for the main area. Reloading preserves both the width and the chosen monitor tab.

**Where did Export go?** In the sidebar, a panel's header retains a compact filter, while sort, **Refresh**, **Clear** and **Export** are collected under **More actions**.